# Worked example: asking Claude aggregate questions about a CSV

A developer has a table and wants Claude to compute over it: sums, filtered counts, group-bys, a date filter. The Claude API offers two routes. The rows can be pasted into the prompt, or the file can be uploaded with the Files API so that Claude queries it with code execution.

Anthropic ran both routes with Claude Sonnet 5 on a public CSV of 1,862 rows. There were 25 aggregate questions, and pandas computed the reference answers. Prompt caching was not used in either route.

| Route | Correct | Run cost |
| --- | --- | --- |
| Table pasted into the prompt | 7 of 25 | $5.01 |
| Files API upload with code execution | 25 of 25 | $0.40 |

**Reading the cost.** The pasted table amounts to about 91,000 input tokens, paid on every request. The upload route came to roughly a twelfth of the pasted route's cost.

**Reading the cost per correct answer.** Dividing $5.01 by 7 gives about $0.72 for each right answer when pasting. Dividing $0.40 by 25 gives $0.016 with the upload. Claude Opus 5 showed the same pattern as Claude Sonnet 5.

The rule that follows: when Claude has to compute over a table, upload it and let code do the querying.

**When the data comes from tools.** Programmatic tool calling applies a related idea to tool output. Claude runs several tool calls from code, and only the filtered result enters the context. On agentic search benchmarks, the reported outcome for this feature is a higher score with 24% fewer input tokens.